**Q: Turned off Mobile simulators in Organization settings ten minutes ago. A teammate's Claude still controls the simulator. Broken?**

Probably not. When an Owner on a Team or Enterprise plan turns off the **Mobile simulators** toggle under **Organization settings > Claude Code**, an app that's already running doesn't necessarily pick up the change at once. If a member leaves the app open, Claude's simulator tools turn off when Claude Desktop next checks for the change, which happens about once an hour.

To apply it right away, have your teammate quit and reopen Claude Desktop. The toggle covers Claude's simulator tools and the iOS Simulator pane in Claude Code Desktop, which is in public beta on macOS.